The `ended_at` timestamp of a Message Batch marks when processing ended, but it plays no part in how long results are kept. The Message Batches API counts 29 days from `created_at`, the moment the batch was created. Results can be downloaded during that period. Once the 29 days are over, they are no longer available for download, however late the processing ended.